Elena runs operations at a firm that stores its deal records in Meridian. A partner has asked to reach those records from Claude, and Elena's first question is whether the firm's existing settings would still hold once people start asking for data that way.

The Claude marketplace listing for Meridian AI, the plugin that gives access to Meridian data directly from Claude, addresses this in one sentence: "Your firm’s data security and granular privacy settings remain intact." So the listing's position is that both things, the firm's data security and its fine-grained privacy settings, stay in place when deal history, IC decisions, relationships, documents and reports are queried from Claude.

When Elena replies to the partner, she quotes that sentence exactly and attributes it to the Meridian AI listing, since it is the listing's claim.